`claude-lock.json` is the lockfile that the `ant apply` command in Anthropic's ant CLI writes. Anthropic advises committing it to the repository. With the file committed, later runs of the command update the same resources instead of creating new ones, whether those runs happen on a developer's own machine or in CI (continuous integration).

```
ant apply
```

Running this command produces `claude-lock.json`.